**Design note: adding outside services to our Claude application through remote MCP servers**

**Goal.** Our application is built on the Claude API, and we want it to use services run by other companies.

**Approach.** A number of companies have deployed remote MCP servers, which expose services and tools remotely over the MCP protocol. Developers link Claude to these servers by way of the Anthropic MCP connector API. The MCP connector is therefore the feature we build on, since it is the Claude API's means of working with third-party remote servers.

**Sourcing candidates.** We begin with the example servers that Anthropic's documentation lists. When a service we want is absent there, we search the GitHub repository at https://github.com/modelcontextprotocol/servers, where hundreds of additional MCP servers can be found.

**Work per server.** Integration effort should be estimated one server at a time. For each, an engineer reads that server's documentation, makes sure we hold the required authentication credentials, and then carries out the connection instructions that the deploying company provides. Ahead of the connection, the same engineer reviews the server's security practices and terms, and we proceed only if we trust it.

**Tool behavior.** We expect no separate triggering model for these tools. Claude treats a connected remote MCP tool like its other tools when it comes to triggering, so our existing assumptions about tool use apply to the new ones as well.